**Q: I'm nervous about letting crm-autopilot run unattended. What is it not allowed to do without me?**

Standing mode, the scheduled sweep of the crm-autopilot skill in Anthropic's small-business plugin, lists five things it must never do on its own:

- Change a deal stage, because stage drives forecasts the owner reports to other people.
- Close a deal or mark it lost.
- Create a deal.
- Send a follow-up.
- Delete anything.

Each of these gets proposed and then waits for the owner. If a close date passes on an open deal, for example, the report asks whether to push the date or mark it lost. The stated aim is that the owner can ignore a standing run for a week without anything irreversible happening.